**`BetaClaudeTagBundleDomain`**

`BetaClaudeTagBundleDomain` is the object that the Claude API's beta Claude Tag endpoints use to represent a Bundle Domain. A Bundle Domain is one network rule belonging to a Bundle. It either allows requests or blocks them, and it applies in the sessions that can use that Bundle. In JSON, the object's `type` field has the value `"bundle_domain"`.